After months of operation, an agent may carry many warnings, some possibly written by the model and some tied to problems that no longer exist. Ahead of switching to Claude Fable 5.2, erase each caution whose reason has lapsed, and give every remaining absolute rule an explanation of where it applies and why. Where the system has already stalled, think about restarting it after cutting back what it remembers. The places to clean are memory files, notes, and instruction files.